An editor at a regional newspaper wants her web automation to select everything in a draft field, and later to erase a couple of stray characters. Her developer, working with the browser toolset of the Claude Messages API, needs a way to express both shortcuts and runs of keystrokes.

The `key` action presses a key or a key chord, and its syntax has two separators. A "+" combines modifiers with a key, so "ctrl+a" holds control with a, and "cmd+shift+p" joins two modifiers to p. A space sequences presses one after another, so "Backspace Backspace Delete" is three separate presses in order. Common key names such as "Return", "Tab", "Escape" and "BackSpace" are supported.

For the editor, "ctrl+a" covers the first job and a space-separated sequence covers the second. The `tool_use` block has `name: "key"` and an input of type `BrowserKeyInput`.